**Our analysts keep asking Claude for Python libraries while working on attachments in Chat. I'm new to administering Claude Desktop on 3P. How do I let those installs work?**

Package managers contact their default index, so add that index's hosts to `allowedEgressHosts`, the list of hosts that commands can reach from the advanced file analysis sandbox (the local VM where Chat in Claude Desktop on third-party, or 3P, runs code). For pip, list `pypi.org` and `files.pythonhosted.org`. A single entry can also open the sites of common package managers. Devices need Claude Desktop 2.42304.0 or later.

Consider the exposure first. Sandbox commands run without an approval prompt by default, and a command can upload anything the sandbox can read to a listed host and run what it downloads from one.